Two separate request templates live in a drone survey company's flight-check script: one asks Claude the pilot's question, and a slimmer one reports the weather reading. The developer left the function description out of the second, reasoning that it had been sent once already.

Anthropic's cURL example for Claude tool use does not trim the follow-up. The request delivering the tool result keeps the same `model`, `max_tokens` and complete `tools` definition as the first. Only `messages` changes, gaining the assistant turn and the tool-result turn:

```json
{
  "model": "claude-opus-5-6",
  "max_tokens": 16000,
  "tools": [{
    "name": "get_weather",
    "description": "Get current weather for a location",
    "input_schema": {
      "type": "object",
      "properties": {"location": {"type": "string", "description": "City name"}},
      "required": ["location"]
    }
  }],
  "messages": [
    {"role": "user", "content": "What is the weather in Paris?"},
    {"role": "assistant", "content": [
      {"type": "text", "text": "Let me check the weather."},
      {"type": "tool_use", "id": "toolu_abc123", "name": "get_weather", "input": {"location": "Paris"}}
    ]},
    {"role": "user", "content": [
      {"type": "tool_result", "tool_use_id": "toolu_abc123", "content": "72°F and sunny"}
    ]}
  ]
}
```

One template with a growing `messages` array can therefore serve both Messages API calls.